An open-source maintainer named Tomasz has the same security workflow firing in three ways: when a contributor opens a pull request, on a weekly schedule, and when he starts it by hand. He wonders whether each run looks at the same code.

They do not. The workflow uses the GitHub Action of the Claude Security plugin for Claude Code, and that Action runs the plugin's ci-review skill. On a pull request, the skill scans the pull request's changes. On any other event, such as a schedule or a manual run, it scans the checked-out branch. So his weekly and hand-started runs cover the branch, while contributor runs cover the change.

In every case the skill runs unattended inside the Action's job, and it leaves its report for the job's later steps.